A law school's clinical director is setting up three programs for the fall: family law, consumer debt and a new clinic for small nonprofits. He wonders which of them come with ready-made questions for a first client meeting.

In the legal-clinic plugin (anthropics/claude-for-legal repository), two of the three do. The generic intake defaults for Family cover relationship, issue, children, safety, orders and hearings. The defaults for Consumer cover debt type, contacts, documentation, filings and deadlines.

Defaults exist for four practice areas: Immigration, Housing, Family and Consumer. For anything outside those four, the `/legal-clinic:build-guide` skill, which helps a supervising attorney write a practice-area guide, tells Claude to ask the supervisor to describe the intake from scratch. The attorney running the nonprofit clinic would therefore supply the interview questions directly, while the family and consumer supervisors start from a list and edit it.